After a bad deploy, the team behind a furniture-design assistant restores its secret store from the previous night's backup. Within minutes, several showrooms appear as **Unlinked** and their Claude requests can no longer be charged to them.

The backup held refresh tokens that had already been used. In Linked billing, which belongs to the Claude Platform OAuth beta, a refresh token renews a customer's access token, and each refresh at `auth.claude.com` replaces the refresh token that was sent. When a replaced token arrives more than 30 seconds after its replacement, the answer is `invalid_grant` and the connection ends. Every token for that customer is revoked, including the newest pair, and nothing can bill the customer until they link again.

The affected showrooms must link again. For any customer whose stored refresh token might be out of date, the team should not send it.